A doctoral student senses that he and his supervisor disagree about whether his project is going well, though neither has said what "well" means. The Optimization Function Selection skill in Anthropic's bio-research plugin names misunderstanding about a project's category as a common source of conflict between trainees and PIs (principal investigators). It recommends an alignment conversation with the PI or committee, in four lines:

1. "I want to make sure we're aligned on how this should be evaluated"
2. "I see this as [framework], scoring [X] on [axis 1] and [Y] on [axis 2]"
3. "Do you agree, or do you see it differently?"
4. "This matters because..." followed by the downstream implications.

The framework is the project type, such as basic science or technology, and each framework has two scoring axes. The skill advises raising this with mentors "before you're 2 years in."